Collecting every conversation a Claude Enterprise user had through Claude in Chrome may mean looking in three places in the Compliance API, since a conversation can be a chat, a remote session (in the cloud) or a local session (on the user's machine). Session coverage here is in beta. The local ones come from scheduled shortcuts and the classic side panel, and their `product_surface` product identifier reads `claude_in_chrome`.